To record a version number or author for a plugin skill, an author adds the optional `metadata` map, which accepts arbitrary key-value pairs:

```yaml
metadata:
  version: "0.1.0"
```

Only two YAML frontmatter fields are mandatory: a lowercase, hyphenated string identifier matching the skill's directory name (`name`), and a string written in the third person with trigger phrases (`description`). The Markdown file carrying this frontmatter sits at `skills/skill-name/SKILL.md`. These rules come from the create-cowork-plugin component schemas in Anthropic's anthropics/knowledge-work-plugins repository.